With preserved thinking, an unusable thinking block after a model switch is handled quietly. A thinking block holds reasoning from an earlier turn, and the new Claude model may be unable to use it. In that case the API drops the block for that request, leaves it off the bill, and Claude replies without the reasoning it held. Such a block never triggers an error. Moving from Claude Fable 5.1 to Claude Opus 5.5 is an example, since Opus 5.5 can't read Fable 5.1's blocks.